**Changing a member's role or removing them from an organization**

When a member should hold a different organization role, the Claude API beta handles the change with a `POST` to that member's path, an operation called Update User:

```
POST /v1/organizations/users/{user_id}
```

If the person should no longer be a member of the organization at all, the request goes to the identical path with `DELETE` instead. The beta reference names that operation Remove User:

```
DELETE /v1/organizations/users/{user_id}
```